Section 7, "Third-Party Work," of the Anthropic SDK for Rust's Individual Contributor License Agreement v2.2 allows a contributor to submit work that is not their original creation. The work goes to Anthropic, PBC separately from any Contribution, the agreement's term for original work the contributor intentionally submits. The contributor identifies the complete details of the work's source and of any license or other restriction they are personally aware of, including but not limited to related patents, trademarks and license agreements. The work must also be conspicuously marked "Submitted on behalf of a third-party: [named here]".